A legal research startup calls several Claude models, some new and some older. The team wants Claude to choose its own reasoning depth per request and needs to know which models allow that.

The feature is adaptive thinking, in which Claude determines for each request whether to think and how much. Its status on Claude Platform is stable, and these model IDs support it:

* **Fable:** `claude-fable-5-2`, `claude-fable-5-1`, `claude-fable-5`
* **Mythos:** `claude-mythos-5-2`, `claude-mythos-5-1`, `claude-mythos-5`, `claude-mythos-preview`
* **Opus:** `claude-opus-5-6`, `claude-opus-5-5`, `claude-opus-5`, `claude-opus-4-8`, `claude-opus-4-7`, `claude-opus-4-6`
* **Sonnet:** `claude-sonnet-5-6`, `claude-sonnet-5-5`, `claude-sonnet-5`, `claude-sonnet-4-6`
* **Haiku:** `claude-haiku-5-5`

The team checks each model ID in its configuration against this list. For every match, requests can set `thinking` to `{"type": "adaptive"}`, whether the model thinks by default or only when asked.